In the Google Search Console – Automations.app plugin from the Claude marketplace, `gsc-page-query-overlap` is the skill that draws on Search Console query-by-page evidence. The listing says it uses that evidence to investigate three things: possible keyword cannibalization, URL swaps, or unhelpful duplicate landing pages. Like the plugin's other skills, it is read-only.